The Skills Cookbook in anthropics/claude-cookbooks is a set of Jupyter notebooks demonstrating Claude's Skills feature for document generation. Its project notes in skills/CLAUDE.md name the focus domain as Finance & Analytics, with practical business applications. The same notes give the target audience as two groups, intermediate developers and business analysts.